**`AGENT["system"]` and `ANTHROPIC_API_KEY` under `cwc-fix`**

`AGENT["system"]` is part of the participant's agent config in Agent Battle, the Claude Managed Agents workshop in anthropics/cwc-workshops. The `cwc-fix` troubleshooting command tells Claude not to touch it or any other participant-edited config, giving the reason that "the problem is infrastructure, not their agent". The same list of prohibitions tells Claude never to echo the value of the participant's `ANTHROPIC_API_KEY` into the chat.